**Could I squeeze out a few more tokens by deferring the search tool as well?**

No. In the Claude API, the entry for the tool search tool must never have `defer_loading: true`, whether you use `tool_search_tool_regex_20251119` or `tool_search_tool_bm25_20251119`. Leave it without the flag:

```json
{
  "type": "tool_search_tool_bm25_20251119",
  "name": "tool_search_tool_bm25"
}
```

On Claude 4.5 and later models, Claude's initial context holds the search tool and any non-deferred tools, and searching is how deferred tools get loaded. At least one tool in the request has to remain non-deferred, and normally that is the search tool. The `defer_loading` flag is meant for the other tools in your catalog, the ones Claude should load on demand.